**Q: What will my users actually see in Claude Code if they try a model I blocked? Does their session just crash?**

Naming a blocked model doesn't end the session. When `deniedModels` names a model, or an `availableModels` list with `availableModelsMatch` set to `"exact"` omits it, the model is hidden from the `/model` picker, and typing `/model <name>` is rejected. At startup, if `--model`, `ANTHROPIC_MODEL` or the `model` setting names a blocked model ID, Claude Code uses the Default option instead.

Hooks and background requests are handled differently. If one names a model that `deniedModels` blocks, for example in an agent hook's `model` field, that request runs on the session's model. Both keys are managed settings that require Claude Code v2.1.283 or later.